**We moved from Anthropic's cloud sandboxes to self-hosted, and our job that reads `/mnt/session/outputs` finds nothing. What broke?**

That directory doesn't exist in self-hosted sandboxes for Claude Managed Agents (beta). On Anthropic's cloud sandboxes, the session's system prompt instructs the agent to copy its final deliverables into `/mnt/session/outputs`. Self-hosted environments omit that instruction from the system prompt.

Finished files remain wherever the agent wrote them, typically somewhere under the worker's working directory. The worker, the process that runs the session's tools on your host, doesn't upload them either. If your job needs one fixed location, put the full path of a directory that the worker's file tools can write to in the agent's system prompt, and read from there.